**Tool prefixes in the Bitmovin connector**

The Bitmovin connector for Claude lists its tools under names that begin with one of five prefixes, and each prefix marks an area. The prefixes are `encoding_`, `general_docs_`, `observability_`, `player_` and `streamlab_`. One listed tool from each group shows the pattern:

```
encoding_ask_bitmovin_encoding
general_docs_fetch_docs_page
observability_query
player_render_stream
streamlab_createStream
```